A site reliability engineer was copying contracted rates into her Claude apps gateway's `gateway.yaml` and had only one cache write price on her rate sheet. She wasn't sure whether she could leave the other out.

Each row in `pricing.overrides`, the list of per-model rates for the gateway's spend meter, needs all five rates: `input`, `output`, `cache_read`, `cache_write_5m` and `cache_write_1h`. The one exception is the legacy `cache_write` key, which fills in whichever cache write rate isn't set. She can set `cache_write` alone to cover both, or set one specific key and let `cache_write` supply the other.

Version matters here. On a gateway server running Claude Code before v2.1.334, she must use `cache_write` in place of `cache_write_5m` and `cache_write_1h`.